**Reference: tool names in the Windsor.ai plugin for Claude**

The Claude marketplace listing for Windsor.ai, a plugin for querying marketing and business data and making changes to campaigns, posts and listings, names 19 tools. The listing gives names only, with no parameters or descriptions, so the groups below are sorted purely by the words in each name.

Data, fields and options:
```
get_data
get_fields
get_options
get_custom_fields
create_custom_field
```

Actions and files:
```
list_actions
execute_action
upload_files
```

Connectors:
```
get_connectors
get_connector_authorization_url
get_connector_connect_info
```

Destinations:
```
get_destinations
get_destination_setup_info
get_destination_tasks
create_destination_task
```

User, login, subscription and contact:
```
get_current_user
get_windsor_login_url
get_subscription_url
contact_windsor
```

Thirteen of the 19 names begin with `get_`. Two begin with `create_`, namely `create_custom_field` and `create_destination_task`. The remaining four are `list_actions`, `execute_action`, `upload_files` and `contact_windsor`. Three names end in `_url`: `get_connector_authorization_url`, `get_windsor_login_url` and `get_subscription_url`.

The listing describes everyday use in terms of conversation and not tool names. To add a data source, meaning a platform such as HubSpot or Google Ads, the user asks Claude for the sign-in link. Once sources are added, the user asks about the data in one chat, and the listing puts the number of available sources at 350+.